**LetsBot in the Claude marketplace**

LetsBot is a WhatsApp Business management platform. It appears in the Claude marketplace as a connector, an integration that gives Claude a set of named tools for working with another service. The listing carries the tagline "Manage your Letsbot conversations and get smart reports."

The tagline names two kinds of work, and the connector's description covers both. Through the connector, Claude can read a user's own LetsBot data, act on it, and turn it into reports. Six kinds of data are named: contacts, conversations, messages, labels, bot settings and campaigns.

Access is tied to one account. According to the listing, everything is scoped to the user's account via OAuth, a standard way of authorizing one application to access an account held with another. In the listing's words, "you only ever see your own data." A report that Claude produces through the connector therefore draws on the LetsBot account of the user who authorized it.

The pairing of reading and acting is visible in the tools for contacts and chats. Four of them have names that begin with "get" and retrieve information:

- `get_contacts`
- `get_contact`
- `get_my_chats`
- `get_unread_contacts`

Two others write to contact records:

- `create_contact`
- `update_contact`

The plural `get_contacts` and the singular `get_contact` are separate tools, as are `create_contact` and `update_contact`. Together these six tools make up the part of the LetsBot connector that reads and edits contacts and chats.